The Bedrock InvokeModel API supports per-message `effort`, a beta that sets effort in a system message's `output_config`, on six models: Claude Opus 5.5, Opus 5.6, Sonnet 5.6, Fable 5.1, Fable 5.2 and Mythos 5.2. The beta value belongs in the request body's `anthropic_beta` array:

```json
{
  "anthropic_beta": ["mid-conversation-output-config-2026-07-01"]
}
```

Claude in Amazon Bedrock has its own shorter list of three: Claude Opus 5.5, Fable 5.1 and Mythos 5.1.